"Revoke an unused certificate" is the last of three responses when a Claude Enterprise MCP tunnel is at its limit of two certificate authorities (CAs) and a replacement needs room for one more. Expired certificates count toward the limit unless they are revoked. Use the first case that matches. If a replacement is partway done and setup didn't stop at the limit, continue it and make no room. If two clusters or first hosts each use one CA, remove one install. Revoke an unused certificate only when neither case applies.